**Do I need to switch anything on in my Zoom account for the Zoom plugin's MCP tools to give good meeting results, or is a token enough?**

It depends on what you expect from the tools. The Zoom plugin's zoom-mcp runbook says to confirm that two AI Companion features, **Smart Recording** and **Meeting Summary**, are enabled if you expect semantic search, meeting assets or transcript-rich recording content to be useful.

To check them, open the Zoom web portal and go to **Admin → Account Management → Account Settings → AI Companion**. This is the fourth and last step of the runbook's preflight checklist.